`auto-connect: not connected` and `auto-connect: left for Connect` are messages that Claude Desktop 20.10192.0 or later writes to `main.log` when an automatic sign-in to a managed MCP server doesn't work. The reason appears under `why`. They apply to both no-click switches, **Auto-connect** (`oauth.autoConnect`) and **Auto-connect with your identity provider** (`oauth.enterpriseManaged`). In that situation the user signs in to the server with a click, the same way as for any other server.